Through the autumn of 2026, a nightly job at an animation studio invited new contractors to the studio's Claude Console organization using an API key. By mid-January 2027 the invitations were no longer going out, although nobody had touched the code.

A platform change explains the symptom. On January 7, 2027, API keys lost, by default, the ability to perform sensitive actions in a Claude Console organization, and inviting members was named as one such action. The block was described as the default behavior, so the studio's developer should treat any key-based script that performs a sensitive action as affected.

A second change arrived the same day and matters for the studio's other plan, automating who holds administrator rights. The Admin API became able to manage admins on January 7, 2027. That applied to most Claude Console organizations, not all, so the developer should verify that the studio's is among them.